**Hands-on steering, goal runs and loop runs in Claude Code**

Goal and loop runs are autonomous ways to run Claude Code work, and hands-on steering is the alternative in which the developer guides the session. Both approaches are available. Deciding which one to use is a skill that the Claude Academy course Claude Code in Action teaches as part of steering the work.